**Helm install of a Claude Enterprise MCP tunnel. Stored CA was lost and setup added a new one. What commands get the new cert served?**

Pull the certificate authority (CA) certificate and server certificate from the `mcp-tunnel` Secret, verify them with OpenSSL 3, and restart:

```bash
kubectl -n mcp-tunnel get secret mcp-tunnel -o jsonpath='{.data.ca\.crt}' | base64 -d > ca.crt
kubectl -n mcp-tunnel get secret mcp-tunnel -o jsonpath='{.data.tls\.crt}' | base64 -d |
  openssl verify -no-CApath -no-CAstore -CAfile ca.crt &&
  kubectl -n mcp-tunnel rollout restart deployment/mcp-tunnel &&
  kubectl -n mcp-tunnel rollout status deployment/mcp-tunnel
```

The `&&` chain restarts the deployment only when verification succeeds. Line one replaces any local `ca.crt`. Without `OK` in the output, stop and revoke nothing. If your install has another name, substitute it for `mcp-tunnel`. Research preview tunnels must be on release 3.0.0 or later.